A law firm or in-house legal team has its own playbooks, precedent, and house style, and Anthropic says Claude can be customized to them through connectors, skills, subagents, and plugins. Those four customization tools are described in Anthropic's deployment guide for the legal industry, which the company presented in its May 15, 2026 article "Deploying Claude across the legal industry."